The `Active matter:` line, found under `## Matter workspaces` in the practice-level CLAUDE.md, is the single source of truth for which matter is active in the matter-workspace skill of Anthropic's ai-governance-legal plugin (claude-for-legal repository). No separate state file exists. The `switch` subcommand edits that line to change matters, and the `none` subcommand sets its value to `none — practice-level context only`.